**Learning the Markifact plugin's workflow**

A new user of the Google Merchant Center by Markifact plugin in Claude may need to learn how marketing operations are discovered and run, how connections and accounts are selected, and how files are handled. The plugin sets aside one of its skills for this onboarding and for later guidance on its workflow. That skill is named getting-started.